**Trace settings in the `anthropic_telemetry_destination` data source**

The Anthropic Terraform provider, which is public beta software, manages an Anthropic organization and its Claude Managed Agents resources as code. Its `anthropic_telemetry_destination` data source describes one OpenTelemetry destination: an OTLP/HTTP endpoint, the request headers sent with every delivery to it, what the exported spans contain, and which workspaces it covers. The destination is looked up by the required `destination_id` (`tdst_...`).

The settings for the traces a destination receives are grouped in a read-only attribute named `traces`. It has four fields, all read-only: `content_mode` (String), `enabled` (Boolean), `endpoint_url` (String) and `max_content_bytes` (Number). Three of them answer basic questions about delivery.

Whether traces arrive is reported by `traces.enabled`, a Boolean that says whether the destination receives traces. When it is false, the destination keeps its other settings.

What the spans hold is reported by `traces.content_mode`. This String has two available values, "metadata_only" and "content".

Where the traces go depends on `traces.endpoint_url`. When the destination has one, the field holds the full URL that the API posts traces to, exactly as it was registered. When the destination doesn't have one, the field is `null`, and the API posts traces to the destination's top-level `endpoint_url` with `/v1/traces` appended. The data source therefore has two attributes named `endpoint_url`: the top-level one is the base URL of the OTLP/HTTP endpoint, and the one under `traces` is a complete address for traces.